**What goes in `data` when the image travels with the request**

The value is a string, not the raw file. Python code that embeds a picture for Claude first fetches the bytes, then base64-encodes them, and finally decodes the output as UTF-8 text. The resulting string is paired with the file's `media_type` in the image block's `base64` source. Here the full sequence ends in a Messages API call to Claude Opus 5.6:

```python
import anthropic
import base64
import httpx2

image_url = "https://platform.claude.com/docs/images/vision-example.jpg"
raw = httpx2.get(image_url).content
encoded = base64.standard_b64encode(raw).decode("utf-8")

message = anthropic.Anthropic().messages.create(
    model="claude-opus-5-6",
    max_tokens=1024,
    messages=[{"role": "user", "content": [
        {"type": "image", "source": {
            "type": "base64", "media_type": "image/jpeg", "data": encoded}},
        {"type": "text", "text": "What is in the above image?"},
    ]}],
)
```